Skill loading happens in five steps for an Agent Skill, on a supported model such as `claude-opus-5-5`. At startup, the system prompt carries the Skill's name and description. The user then makes a request. Claude reads the instructions into context with a bash command:

```bash
cat pdf-processing/SKILL.md
```

Next it decides whether any file that `SKILL.md` references is needed, and finally it completes the task using what it loaded. Here `pdf-processing` is a custom Skill, separate from the pre-built `pdf` Skill.